**Q: If a team's policy on the Claude apps gateway has its own `permissions.deny`, does that wipe out the denies in our catch-all policy?**

It doesn't. In the Claude apps gateway's managed policies, deny-lists and hook arrays take the union of the `match: {}` base and the specific policy, so entries from both apply. If the catch-all denies `WebSearch` and the team policy denies `WebFetch`, that team loses both tools.

The union rule covers these keys:

* `permissions.deny` and `permissions.ask`
* `disabledMcpjsonServers` and `deniedMcpServers`
* `blockedMarketplaces` and `deniedModels`
* The `hooks` event-type arrays

Allow-lists behave differently. For `availableModels` and `permissions.allow`, the specific policy's list fully replaces the one in the base.